**A rejected message that Claude still sees**

Lucas wrote a `UserPromptSubmit` hook for his TypeScript Agent SDK app that returns both `decision: "block"` and `continue: false`. He assumed a message rejected during a running turn would vanish, but it was still in the conversation on the next turn.

For a message picked up mid-turn, Claude Code distinguishes dropping from stopping. It drops the message only when the hook's output is a block alone. It stops the message instead when:

- the output sets `continue: false`, even beside `decision: "block"`, or
- the hook is a prompt hook that answers `ok: false` without `continueOnBlock: true`.

A stopped message waits for its own turn and produces a result. Its text stays in the conversation, so Claude sees it on the next turn. To discard such messages, Lucas removes `continue: false`, then adds a timeout because dropped messages yield no result.